**Get File Metadata on Google Cloud (Anthropic managed)**

On Google Cloud, Anthropic managed, Claude's beta Get File Metadata endpoint is reached through `claude.googleapis.com`. The URL contains the project, the location `global` and the workspace ID, followed by `/invoke/v1/files/$FILE_ID`. Authentication uses a Bearer access token that the command obtains by running `gcloud auth application-default print-access-token`.

```bash
curl https://claude.googleapis.com/v1/projects/$ANTHROPIC_GOOGLE_CLOUD_PROJECT/locations/global/workspaces/$ANTHROPIC_GOOGLE_CLOUD_WORKSPACE_ID/invoke/v1/files/$FILE_ID \
    -H 'anthropic-version: 2026-10-21' \
    -H "Authorization: Bearer $(gcloud auth application-default print-access-token)"
```